`CLAUDE_CODE_ADDITIONAL_DIRECTORIES_CLAUDE_MD` affects directories that you add to a Claude Code session with `--add-dir`. While it's set, the `CLAUDE.md` in each added directory loads. The same isn't true of an `AGENTS.md` that Claude would read through the **Project instructions** setting (v2.1.277 or later): an added directory's `AGENTS.md` doesn't load. This is one of the places where the two instruction files are treated differently.